**Analytics API versus the spend limit endpoints**

The Analytics API is where a Claude Enterprise organization gets per-user and time-bucketed usage and cost reporting. That reporting is separate from the spend limit endpoints of the Claude Enterprise Admin API, which cap members' usage credit spending and handle their requests for a higher limit. The Admin API is in public beta for Enterprise plans with usage credits enabled. Besides spend limits, it can set project tags, a beta feature for tracking spend by cost code.